Not every model gateway can be reached with a fixed key, so start by asking what yours accepts from a self-hosted Claude Managed Agents server. A gateway that wants short-lived tokens calls for `supplier: oauth_exchange`. One that validates Microsoft Entra ID tokens against its own app registration calls for `supplier: azure`. Both are written under `inference.credentials` in the settings file. In either case, remove the block for a long-lived key, shown here, and put the new supplier's block where it stood.

```yaml
inference:
  credentials:
    supplier: env
    env: { var: LLM_GATEWAY_KEY }
    send_as: { header: x-api-key }
```